A controller at a mid-sized manufacturer is deciding whether Anthropic's finance plugin suits his team. His worry is that its workflows were written around particular vendors, and that his team would be following instructions meant for software it doesn't use.

The plugin's `CONNECTORS.md` file, in the `anthropics/knowledge-work-plugins` repository on GitHub, addresses this directly. It says plugins are "tool-agnostic": they describe workflows in terms of categories, such as data warehouse, chat or project tracker, rather than specific products. A workflow refers to a kind of tool, and a placeholder such as `~~chat` stands for whichever tool the user connects in that category. For the controller, this means the workflows are written around the role a tool plays, and he can judge the fit by matching his team's software to those categories.